**The zsh warning in the claude-for-msft-365-install `verify` skill**

The `verify` skill of Anthropic's claude-for-msft-365-install plugin warns that the Bash tool runs zsh. The plugin's shell scripts, by contrast, start with `#!/usr/bin/env bash`. A command typed inline therefore runs in a different shell from the one the scripts use. The skill says to test bash-only behaviour, such as `shopt` and glob semantics, inside a heredoc and not inline:

```bash
bash <<'EOF'
…
EOF
```